# Glossary: Defined Terms in the Claude for Financial Advisors CLA

Section 1 of the Individual Contributor License Agreement (CLA), v2.2, for Anthropic's Claude for Financial Advisors project defines the terms below. The agreement calls Anthropic, PBC the "Company."

**You (or Your).** This is the party making the agreement with Anthropic, either the copyright owner or a legal entity that the copyright owner has authorized. When a legal entity contributes, it is grouped with every other entity that controls it, is controlled by it, or is under common control with it, and the group is considered a single Contributor.

**Control.** For that grouping, control can arise in any of three ways:

1. An entity holds the power, direct or indirect, to cause the direction or management of another, whether by contract or otherwise.
2. It owns fifty percent (50%) or more of the outstanding shares.
3. It has beneficial ownership of the entity.

**Contribution.** The term means any original work of authorship that You intentionally submit to Anthropic for inclusion in, or documentation of, any product Anthropic owns or manages. Modifications or additions to an existing work are included.

**Work.** This is the agreement's label for those products owned or managed by Anthropic.

**Submitted.** Any form of electronic, verbal, or written communication sent to Anthropic or its representatives counts. The agreement lists electronic mailing lists, source code control systems, and issue tracking systems that are managed by, or on behalf of, Anthropic for the purpose of discussing and improving the Work, and it says the list is not exhaustive. One category is excluded: communication that You conspicuously mark, or otherwise designate in writing, as "Not a Contribution."